**A 400 from an earlier computer tool, even on Bedrock**

Moving a request to Amazon Bedrock does not always rescue an older desktop control integration. When the model is Claude Opus 5.6 or Claude Sonnet 5.6, the earlier computer use tools are answered with a 400 there too. The fix for these two models is to replace the old declaration with the current request shape, which is called the computer toolset:

```json
{"tools": [{"type": "computer_toolset_20260801"}]}
```